Team names in an esports organization are full of emoji, commas and stray spaces. A developer turning them into labels on Claude projects wants a check that runs before each name is sent.

Project tag values in the Admin API (beta, header `ce-project-tags-2026-10-09`) follow these rules:

* The length is 1–256 characters, and spaces and commas inside the value are fine.
* The value can't start or end with whitespace.
* It can't start with `anthropic:`, in any letter case.
* It can't contain tabs, line breaks, other control characters, or invisible characters such as zero-width spaces or the joiners inside combined emoji.

So `Night Owls, Academy` passes. A name with a trailing space needs trimming, `Anthropic:Fans` breaks the prefix rule, and a name with a combined emoji needs that emoji taken out or replaced.